**Q: New to this. Where should the definitions of my Claude agents and their environments live? Should my app create them on startup?**

Keep them as files in your repository. Agents and environments on the Claude API are relatively static, so they belong with your repo, CI and terminal, not with per-task application code. The layout uses these paths:

```
agents/
environments/
claude-lock.json
```

Sync the files to the API with the Anthropic CLI (`ant`), either by hand or from a CI job:

```sh
ant apply
```

When you want to check the result, inspect the resources from a terminal with `ant` calls such as `list` and `retrieve`. Your application then uses the SDK for the dynamic part, creating sessions and handling their events.